# Questions and Answers: Getting Zoom Command Channel Messages Delivered and Read

These answers follow the Windows command channel example for the Zoom Video SDK, found in the partner-built Zoom plugin of Anthropic's knowledge-work-plugins repository. The command channel exchanges custom data among the participants of a session.

**What format suits structured data?**
JSON is the example's recommendation. It includes `<json/json.h>` and places each message in a root object, where `"type"` names the kind of message and `"data"` holds its values.

**How does a receiver read such a message?**
The function `HandleJsonCommand(const std::wstring& cmd)` first converts the incoming wide string to a `std::string`. It then parses that text with a `Json::CharReaderBuilder` over an `std::istringstream`:

```cpp
std::string narrowStr(cmd.begin(), cmd.end());
Json::Value root;
Json::CharReaderBuilder builder;
std::istringstream stream(narrowStr);

if (Json::parseFromStream(builder, stream, &root, nullptr)) {
    std::string type = root["type"].asString();
    Json::Value data = root["data"];
}
```

Dispatch happens only after a successful parse. For the sample `"position"` type, the function reads `data["x"].asInt()` and `data["y"].asInt()`.

**Why would a receiver get no commands at all?**
The example attributes this to a channel that is not connected. A sender should wait until the delegate callback `onCommandChannelConnectResult(bool isSuccess)` fires with `true`, and only then begin sending.

**What explains Unicode issues?**
An encoding mismatch is the cause that the example gives. Its remedy is consistent use of `std::wstring`, and that extends to string literals, which take the `L` prefix:

```cpp
m_cmdChannel->sendCommand(user, L"message");
```

In that line, `m_cmdChannel` is the example's pointer to the `IZoomVideoSDKCmdChannel` object.